The `@zoom/rtms` SDK is one of two ways to implement Zoom Realtime Media Streams (RTMS) described by the zoom-rtms skill in the Zoom plugin for Claude. The skill recommends the SDK and calls its quickstart, `examples/sdk-quickstart.md`, the fastest approach for getting meeting transcripts. The alternative is a manual WebSocket implementation of the raw protocol, covered in `examples/manual-websocket.md`, which the skill offers as the starting point when full protocol control is needed.